**Why a freshly deployed legal agent template needs adaptation**

Five things have to be fitted to a team's own environment before one of Anthropic's legal agent templates will work: the document management system, the contract repository, the Slack workspace, the routing of notifications and the cadence of review. Out-of-the-box operation was never the intent, since the templates are offered only as places to start. For that reason the anthropics/claude-for-legal repository on GitHub calls its Claude Managed Agent templates "cookbooks, not products."